A changed tag does not show up right away on a local session listed by the Claude Compliance API; it becomes visible after the session makes its next inference call. The reason is that the session reports only what its latest retained call was sent with, as key text mapped to value text, in the `tags` field. An empty map has two possible causes: that call carried no tags, as with one made in a project, or the organization's tags aren't served.